**Q: My Claude app gets all kinds of requests and one big prompt does a mediocre job on most of them. Is there a known pattern for this?**

Yes, it's called a routing workflow. Instead of pushing every request through a single one-size-fits-all prompt, your application first categorizes each incoming request and then sends it to a processing pipeline that specializes in that category. The pattern exists for the problem you describe: different types of user requests need different handling approaches. When you build with the Claude API, the categorizing is done by an initial call to Claude, and its answer determines which specialized pipeline receives the user's input.